**Q: I'd like to try the daily-brief quickstart, but I'm a bit worried it'll post a wall of text and ping half my team every morning. Does the sample config do anything about that?**

It addresses both worries. The example preferences file for the daily-brief quickstart (the scheduled Claude Managed Agents agent in anthropics/claude-quickstarts that posts a weekday brief to Slack) has these two parts:

```markdown
## Length

- At most 8 lines. A count is never an item.

## Mentions

- Mention no one. Write names as plain text.
```

Length caps the brief at 8 lines and rules out a count as an item. Mentions tells the agent not to mention anyone, so a colleague's name appears in the post as plain text.